**Shadow mode vs. rollout percentage in Inference hooks: aren't those the same knob?**

They control different things. Shadow mode concerns enforcement: the allow or deny verdicts from your AI security server are observed on live traffic, but they aren't acted on. A Claude Enterprise organization can therefore see how its server judges real requests without blocking anyone on day one.

A rollout percentage concerns volume. It limits inspection to a fraction of requests that you choose. Pick shadow mode when you want to watch verdicts with no effect on users, and pick a rollout percentage when you want only part of the traffic inspected. Both let enforcement arrive at your own pace.